Including the `email` scope in a refresh, for an app that uses signing in with Claude (a Beta Service), puts the Claude account's current email address into the ID token that the refresh returns. A refreshed ID token never has the `email_verified` claim, however. That absence carries no information about the address, which might be verified or might not, so the refreshed token alone can't answer the question.